Next year's roadmap meeting at a veterinary software company stalls on one question: how long can the visit-note summarizer keep calling `claude-sonnet-5-5` before the model disappears? The engineering manager would rather not schedule an emergency rewrite.

There is no emergency, but the move belongs on the plan. Claude Sonnet 5.5 came out on September 28, 2026, and now carries the status Active (legacy). Active means it is still available, so the summarizer keeps working. Legacy means a newer model has taken its place as the current Sonnet, namely Claude Sonnet 5.6, and Anthropic suggests that developers consider migrating to it. Retirement of Claude Sonnet 5.5 will come not sooner than September 28, 2027. That date is a floor, which gives the manager a known minimum window in which to test the summarizer on Claude Sonnet 5.6 and switch.